SEP-2567 (created 2026-03-11) covers Model Context Protocol (MCP) servers that bind auth artifacts to the session ID. A server that stores OAuth PKCE verifiers keyed on the session ID should put a server-generated nonce in the OAuth `state` parameter in place of that ID. Session-to-user pinning maps are not needed once every request is independently authenticated. The proposal describes the migration as mostly mechanical but worth a review, since auth code is involved.